**Shell and files yes, internet no**

*So my agent in Claude Managed Agents only has to edit files and run commands. How would I write the `tools` argument in Python so that it gets those abilities without the web ones?*

Add the prebuilt toolset, then disable what you don't want by name. The tool type `agent_toolset_20260401` brings in the ready-made agent tools, among them bash, file operations and web search. Its `configs` list adjusts individual tools:

```python
tools=[
    {
        "type": "agent_toolset_20260401",
        "configs": [
            {"name": "web_search", "enabled": False},
            {"name": "web_fetch", "enabled": False},
        ],
    },
]
```

Pass that to `client.beta.agents.create`. Trimming the set this way follows the guidance for Claude Managed Agents (beta): an agent should hold only the tools that its task calls for.